**Questions and Answers on Windsor.ai for CRM & Pipeline**

**What does the plugin connect to?**
The Windsor.ai for CRM & Pipeline plugin for Claude comes with the Windsor Pipeline connector, and that connector connects to mcp.windsor.ai.

**What kinds of reports does it produce?**
Its marketplace listing names win rate by source, pipeline by stage, the funnel from impressions to won deals, and closed-won revenue against ad spend per channel. It also names three costs by campaign: per lead, per opportunity and per won deal.

**Which stages make up the funnel?**
The `/full-funnel` command begins at ad impressions and continues through clicks, Google Analytics 4 (GA4) sessions, leads, deals and won deals, giving the rate between each step.

**Is there a week-over-week comparison?**
Yes. Running `/weekly-marketing-sales-summary` compares ad spend, leads, new deals, won deals and won revenue for the last 7 days with the 7 days before.

**Can GA4 or GoHighLevel data be examined on its own?**
Each has a dedicated skill. The google-analytics-4 skill analyzes website or app data such as sessions, users, new users, engagement and conversions/key events. The gohighlevel skill analyzes data from the GoHighLevel CRM (customer relationship management system), such as contacts, opportunities, pipeline stages, deal value, appointments and campaigns.

**What does blended-revenue-analyst do?**
It combines ad spend with GA4 and CRM data through Windsor.ai. The result shows which channels and campaigns generate leads, deals and won revenue, using measures such as cost per lead, cost per opportunity and cost per won deal.